After a month of using Claude Code through his employer's Google Cloud project, Diego wants his own internal tool to call Claude. He wonders whether he needs an Anthropic API key and a different set of details.

On Claude Models on Google Cloud (Google managed), sign-in uses Google Cloud credentials, and the route from his own code is an SDK's `AnthropicVertex` client. The name fits the service: SDK clients for Google managed contain Vertex, because Agent Platform was formerly Vertex AI. A client whose name contains GoogleCloud belongs to the separate Anthropic managed service.

The two values he needs are ones he already has. Claude Code, Claude Desktop and the SDK clients all ask for the Google Cloud project ID and the region. Diego can read both from `/status` in Claude Code, on the GCP project and Default region lines.